**Paging through Claude Platform Admin API results**

*Writing my own Admin API wrapper. Need the pagination spec.*

Pagination is specified in the Admin API reference for Claude Platform, at `https://platform.claude.com/docs/en/api/admin.md`. The same reference defines each endpoint's parameters and responses, so it covers three things a wrapper has to model: inputs, outputs and paging. The Admin API is the organization management API, and its separate guide, `https://platform.claude.com/docs/en/manage-claude/admin-api.md`, is the place for authentication and SDK/CLI usage. Adding to your notes is easy because docs URLs ending in `.md` return Markdown:

```bash
curl https://platform.claude.com/docs/en/api/admin.md
```